An IT administrator at a logistics firm runs an LLM gateway, the server that sits between her developers' Claude Code sessions and the model provider. One morning several developers report that Claude Code acts differently than it did the week before. She compares the gateway's configuration with last week's copy and finds no edits, so she is inclined to dismiss the reports.

The gateway is only one place where behavior gets decided. Part of how Claude Code works ships inside the installed version itself. If those developers moved to a newer Claude Code release, their sessions can change across the whole deployment while the gateway configuration stays exactly as it was. Her next step is to ask which Claude Code version the affected developers now run and whether it differs from the version she last tested.